**Finding a kind of activity in your collector**

An administrator who collects OpenTelemetry logs and metrics from Claude Desktop on third-party (3P) can separate the activity by stream. Chats and tasks arrive with `service.name` set to `cowork`. Events from the desktop application itself arrive under `claude-desktop`. Code sessions use `claude-code-desktop` by default, and a different `service.name` in `otlpResourceAttributes` replaces that label. Organizations that manage Claude Code in the terminal from the Enterprise Admin Console also receive data from signed-in terminals, which is labeled `claude-code` or with the `service.name` that they chose.